Three statuses close out a Model Context Protocol (MCP) Specification Enhancement Proposal (SEP) for different reasons. `final` means that all artifacts are complete and the PR is merged, and the sponsor sets it. `superseded` means that a newer SEP has replaced this one, and the sponsor sets it too. `withdrawn` means that the author withdrew the SEP, and it may be set by either the author or the sponsor. The sponsor is the person acting for the group that backs the proposal.